**Q: Our Claude workspace got locked to the US when the old global routing opt-out was migrated. We'd now like the performance and availability of global routing. What do we change?**

Update two inference geo settings on the workspace: add `"global"` to `allowed_inference_geos`, the list of geos the workspace may use, and set `default_inference_geo`, the fallback for requests that omit `inference_geo`, to `"global"`. The default must be one of the allowed geos.

In the Claude Console, open `platform.claude.com/data-controls/residency`, select the workspace, and use the **Allowed** and **Default** menus under **Inference geo**. Click **Save**, then **Confirm**. With the Admin API, put both fields in the `data_residency` object of an Update Workspace request:

```json
{
  "data_residency": {
    "allowed_inference_geos": ["us", "global"],
    "default_inference_geo": "global"
  }
}
```